Halfway through looking at rental cottages in Europe, a restaurant chef learns that his leave has moved by a week and that one friend can afford less than planned. He does not want to throw away the search he has built. The Novasol plugin for Claude, which searches holiday homes across Europe, lets him refine on the fly. Its marketplace listing names four kinds of adjustment: changing dates, shifting the destination, tightening the budget and adding amenities. The chef tells Claude the new dates and the lower budget in the same conversation, and the listing says the results update instantly. If the revised week suits another region better, he can shift the destination in the same way, or add an amenity the group wants.